Yuki maintains a history page of decisions on staff asks for more Claude usage at a biotech company. It breaks on older entries, where a name is blank or the key that made the decision can no longer be found.

These gaps are expected in the Actor objects of the Claude Enterprise Admin API (public beta, Enterprise plans with usage credits enabled). An Actor identifies who submitted or resolved a spend limit increase request, and it has two types. A `user_actor` carries `user_id`, the same value that the `actor_ids[]` filter accepts. Its `name` is `null` if the account was deleted or no name was set, and its `email_address` is `null` if the account was deleted. A `scoped_api_key_actor` carries `scoped_api_key_id`, prefixed `apikey_`. That key may since have been deleted or revoked, so Yuki should treat the ID as a historical reference and let the page tolerate a failed lookup.